# Worked example: a developer's first session on Claude Desktop v1.44121.1

Priya works in the Code tab of Claude Desktop, in a third-party (3P) deployment. Her computer has just received v1.44121.1, released on 2026-09-02, and she tries what it added.

**Two tasks at once.** She is refactoring a parser and wants a second session for its tests. She opens the View menu, then the Split View submenu, and places a new session beside the first. The submenu could also have put it below. To read her changes at full size, she opens the diff pane in a window of its own, which the release allowed for side panes including terminal, plan and preview.

**A custom output style.** Priya checks the available Claude Code output styles by typing:

```
/output-style
```

The "Output style" submenu in the session menu serves the same purpose of viewing and switching. None of the styles fits, so she picks "New style…" and describes in plain language what she wants: short answers that list the changed files first. The option drafts a custom style from that description. The default style setting is in Settings › Claude Code.

**A scheduled task.** Local scheduled tasks reached the Code tab for 3P deployments in this version, bringing it level with Cowork. She sets one up with the command below, and the Scheduled page is there for her as well.

```
/schedule
```

**A remote session.** Later she works in an SSH Code session and attaches a log file, an ability that v1.44121.1 also added for 3P deployments.